Tidying up after the season, a ski resort's developer finds that the snow-report bundle uploaded for Claude has nine revisions. The product is being retired, and the cleanup plan is a loop that removes each revision before removing the bundle.

The loop is unnecessary. The bundle is a custom Agent Skill, and deleting a Skill also deletes all of its versions. One Python SDK call does it:

```python
import anthropic

client = anthropic.Anthropic()

client.skills.delete(skill_id="skill_01AbCdEfGhIjKlMnOpQrStUv")
```

The same behavior makes this the wrong call for discarding one bad revision, because versions pinned in Messages API requests go along with the rest. Custom Skills are also shared across the workspace: any API key with access to it can read, use and delete them. The developer should check that no other resort app lists this `skill_id` before running the call.